# Code Review: A Script for a Claude Tag Sandbox

A teammate proposes that Claude Tag run this script during a Slack channel task, in a newly created Anthropic-hosted environment where no admin has changed the network settings:

```bash
curl https://example.com/status
ssh deploy@example.com uptime
```

**Line 1 depends on an allow layer.** Commands that Claude runs in its sandbox, the isolated environment built for the thread, get no special treatment. Agent Proxy, the network boundary around the sandbox, applies its rules to `curl` and to a `fetch` call in code alike. The request is blocked unless the host is permitted by a credential's allowed websites, an allowed domain entry, or the environment's network access setting.

**The default is narrow but not closed.** A new environment starts at **Limited access**, which covers a documented set of package registries and developer hosts. If the host in this script is not in that set and no other layer allows it, line 1 fails until an admin adds it. Teams that want even those default hosts closed off can pin an environment with a stricter level such as **No access**, after which line 1 relies on a domain entry or a credential's rule.

**Line 2 cannot work.** Agent Proxy passes HTTP and HTTPS and nothing else. SSH is a different protocol, so it cannot cross even after `example.com` is allowed. A database client that speaks its native wire protocol would fail for the same reason.

**Requested change.** Remove the `ssh` line, replace it with an HTTPS request if the system offers one, and confirm that the host is allowed.